**I'm charting `ttft_ms` from Claude Code as the exact moment the model's first token shows up. Is that right?**

Not quite. The name does stand for time to first token, but the measurement ends earlier than that. On Claude Code's `claude_code.api_request` OpenTelemetry event, `ttft_ms` counts the milliseconds from the start of the request until the first event of the API's response stream arrives, and that stream event comes ahead of the first token. Label the chart as time to the first stream event if precision matters to you. The attribute requires Claude Code v2.1.268 or later. For the duration of the request itself, use `duration_ms` on the same event.